**Three return shapes, one thing for Claude to read**

A single tab entry, a list of entries, or no value: tab actions in a custom driver return one of these, yet on success Claude reads only the `browser_state` block that the SDK builds from the driver's state report. In the beta browser toolset of the Python and TypeScript SDKs, the single entry comes from `new_tab` and `switch_tab`, the list from `list_tabs`, and the empty return from `close_tab`.